# Decision guide: which Claude for Government portal view do you need?

The Claude for Government web portal offers three views: the admin view, the account view, and the tenant view. You change views with the links in the footer. A tenant is your agency's deployment, and it holds your organizations. Match your question to a view and a page.

| What you want to know | View | Where to look |
|---|---|---|
| What role and seat tier does a member have? | Admin view | **Users**, under **People** |
| What is stopping members of my organization from using Claude? | Admin view | **Readiness**, under **Settings** |
| What are my own account details, usage, and sessions? | Account view | Select **Switch to user view** |
| What is blocking each organization, and where is the fix? | Tenant view | **Readiness** |
| Who are the tenant administrators? | Tenant view | **Admins**, under **Settings** |

**If you own an organization,** the admin view is where you manage it. To check on your own account, select **Switch to user view**, since the footer links use the name "user view" for the account view. **Switch to admin view** brings you back.

**If you are a tenant administrator,** you also have **Switch to tenant view**. Choose that view when the question involves more than one organization, because it covers all of them. When the answer lies inside one organization, select its name in the tenant view to open its admin view.

**Readiness exists in two views.** The admin view's version concerns what blocks members, and the tenant view's version reports blockers organization by organization.

**When you review Admins,** count the names. A tenant should keep at least two tenant administrators.